**Q: We plan on Opus and hand the follow-up turns to another Claude model. Surely whatever Opus reasoned through is visible to the rest of the lineup?**

Not always, and the Opus version matters. Among models with preserved thinking, which governs whether a model can use thinking blocks you send back, blocks from Claude Opus 5.6 are readable only by Opus 5.6 itself.

Blocks from Claude Opus 5.5 and Claude Opus 5 travel further. Claude Fable 5.2, Claude Mythos 5.2, Claude Fable 5.1, Claude Mythos 5.1, Opus 5.6, Opus 5.5, and Claude Sonnet 5.6 all read them. Claude Sonnet 5.5 and Claude Haiku 5.5 can't. A handoff from Opus 5.5 to Sonnet 5.6 keeps the reasoning, while a handoff to Sonnet 5.5 has the API drop those blocks for that request, unbilled and without an error.